A product analyst named Wen has written a shell script that rejects risky SQL. She now needs Claude Code to run it whenever her database helper issues a shell command, and she isn't sure where that wiring belongs.

In Claude Code, her helper is a subagent, a specialized assistant defined in a Markdown file, and the wiring goes in the file's YAML frontmatter as a `PreToolUse` hook. The `db-reader` example shows the shape:

```yaml
---
name: db-reader
description: Execute read-only database queries. Use when analyzing data or generating reports.
tools: Bash
hooks:
  PreToolUse:
    - matcher: "Bash"
      hooks:
        - type: command
          command: "./scripts/validate-readonly-query.sh"
---
```

The `matcher` selects Bash calls, and `command` names the script to run before each one. This hook blocks only common SQL write keywords and lets other writes through, so Wen should pair it with a read-only database user.